`BetaPluginMarketplaceValidationPluginErrorObject`, `BetaPluginMarketplaceValidationPluginWarning` and `BetaPluginMarketplaceValidationPluginWarnings` are three object types defined in the Claude API's beta Plugin Marketplaces reference. All three relate to validation. The singular and plural warning names are separate types. The same reference documents two validation endpoints, `validate_repository` and `validate_archive`, which check whether a plugin marketplace would synchronize into claude.ai.

```
BetaPluginMarketplaceValidationPluginErrorObject object
BetaPluginMarketplaceValidationPluginWarning object
BetaPluginMarketplaceValidationPluginWarnings object
```